**Q: First time registering keys manually for Claude's Workload Identity Federation. Do I paste in the whole JWKS document, and is it set-and-forget?**

Paste only part of it, and plan to maintain it. The `inline` mode takes the `keys` array of JWK objects from your JWKS (public key set) document, without the wrapper object:

```json
{ "type": "inline", "keys": [...] }
```

Anthropic makes no outbound request in this mode, which suits air-gapped environments, self-managed Kubernetes clusters with cluster-internal issuer URLs, and teams that want explicit control over key rotation.

Inline keys never refresh automatically. Once your identity provider rotates its signing keys, all token exchanges fail signature verification until you update the issuer configuration with the new JWKS.